**Who invoked a tool call in the Claude Messages API**

A tool call in the Claude Messages API can come straight from the model, or a server tool can make it on the model's behalf. The API marks the first case with `DirectCaller` and describes invocations generated by a server-side tool with `ServerToolCaller`. One more variant, `ServerToolCaller20260120`, completes the set. These three form the union `ToolUseCaller`, the type of the `caller` field on blocks such as `ComputerKeyToolUseBlock`.